A scheduling agent for a chain of gyms worked until a developer connected a second MCP server for class bookings. Now requests to start a session are rejected, and so is an attempt to add the server to an existing session.

The likely cause is a host check in Claude Managed Agents (beta). When a cloud environment uses `limited` networking and `allow_mcp_servers` is off, which is the default, a check at session creation rejects the request if an MCP server's host is missing from the environment's `allowed_hosts`. The same check runs when a session update changes `mcp_servers`, which explains the second failure.

The recommended fix keeps `allow_mcp_servers` off. The developer confirms that the booking server is one the company operates or trusts, then adds its host to `allowed_hosts`. Once listed, that host is also reachable by code running in the sandbox.